**Show me a Go function that sorts a support ticket into a struct with Claude Opus 5.6. I don't mind beta.**

Pass a pointer to your struct as the schema. This struct-as-schema form of structured outputs is in beta in the Claude Go SDK, so the call is `client.Beta.Messages.New`.

```go
type Ticket struct {
	Category string `json:"category"`
	Urgent   bool   `json:"urgent"`
}

func main() {
	client := anthropic.NewClient()

	var ticket Ticket
	_, err := client.Beta.Messages.New(context.Background(), anthropic.BetaMessageNewParams{
		Model:     anthropic.ModelClaudeOpus5_6,
		MaxTokens: 1024,
		Messages: []anthropic.BetaMessageParam{
			anthropic.NewBetaUserMessage(anthropic.NewBetaTextBlock(
				"Classify this ticket: checkout is down for all customers.",
			)),
		},
		OutputConfig: anthropic.BetaOutputConfigParam{
			Format: anthropic.BetaJSONOutputFormatParam{Schema: &ticket},
		},
	})
	if err != nil {
		panic(err)
	}

	fmt.Printf("%#v\n", ticket)
}
```

The SDK generates a JSON schema from `Ticket`, transforms it, and unmarshals Claude's response into `ticket`. Read your values from that variable once `err` is checked. The stable `client.Messages.New` method takes a raw JSON schema instead.